Claude Haiku 5.5 (`claude-haiku-5-5`) thinks by default, and the tokens it spends on thinking count toward `max_tokens`. A Message Batches API request that asks it for a single word, positive, negative or neutral, therefore sets `max_tokens=1024`, leaving room for thinking as well as the label. In the Anthropic Python SDK:

```python
params = MessageCreateParamsNonStreaming(
    model="claude-haiku-5-5",
    max_tokens=1024,
    messages=[{
        "role": "user",
        "content": f"Classify as positive/negative/neutral (one word): {text}"
    }]
)
```